*Solo dev here, and my review bot is a single Claude Sonnet 5 call. The "report every issue, a separate verification step will filter" style of prompt seems meant for multi-stage pipelines, so I skipped it. Mistake?*

You can use it as is. That coverage-oriented prompt tells Claude Sonnet 5 to report every issue, uncertain and low-severity ones included, and not to filter for importance or confidence because a separate verification step will handle that. It is usable even when no actual second step exists. That said, moving confidence filtering out of the finding step often helps, so a later stage is worth considering. If you want the single call to filter its own findings instead, give it a concrete reporting threshold rather than a word like "important."